A human resources director has been asked to plan how staff should first meet AI assistants, and she is unsure whether leadership should set the direction or leave it to individual teams. Canva, the design and collaboration platform, offers one answer in Anthropic's customer story about the company. When Canva began formalizing and expanding its AI assistant tooling in mid-2024, it followed a top-down philosophy driven by its founders. The aim was to empower the workforce through familiarity with the technology. Samantha Garrett, who heads Canva's internal AI Solutions team within the IT Department, described how that worked in practice: "We knew it was up to us to give our team the space and time to test, learn and discover what good prompting looks like." The direction came from the founders, and employees were given room to practice.